**Some turns from my multi-agent Claude Managed Agents session are missing from the main trace. Where did they go?**

They are probably in a trace of their own. In a multi-agent session each subagent has its own thread (one agent's conversation), and the Claude API places `anthropic.session.turn` spans according to what started them. A turn on another thread nests under the turn that called it, so it stays in the caller's trace. A turn that begins because another thread replied is different: no request started it, so it has no parent and opens a new trace. Search your backend by `anthropic.session.id` to find those turns together with the rest of the session. This OpenTelemetry tracing is in beta, so span names and attributes can change.